**Q: I tweaked the system prompt for my Claude Managed Agents agent. Do I need to create a whole new agent and swap IDs everywhere?**

No. Call `agents.update()` on the agent you already have. In Claude Managed Agents (beta; the SDK sets the `managed-agents-2026-04-01` header for you), an update that changes the agent creates a new version under the same agent ID, so the ID in your code stays valid. New sessions that don't pin a version pick up the new version. Sessions created before the update keep the version they started with, so create a fresh session when you want to see the new system prompt at work.